**Reasoning lost when a conversation falls back to Claude Fable 5**

A conversation that starts on Claude Fable 5.2 and is routed to Claude Fable 5 continues without error, but the older model works without the newer model's earlier reasoning. The API removes what Claude Fable 5 is unable to read. Your code's job on Claude Fable 5.2 is simply to return that reasoning content on each turn exactly as received, even when it is empty. The content in question is the `thinking` blocks.